An ID, the time of the user's last Claude login, and the way that login was made: these are the details an app receives when someone on a Claude Team or Enterprise plan enters it with their Claude account. If the app requests a name and email address, it receives those as well. This exchange is part of the beta feature for signing in to other apps with Claude.